**`client.beta.vaults.delete` and `client.beta.vaults.archive`**

`delete` and `archive` are two distinct methods on the beta vault resource of the Anthropic Python SDK, and each takes a `vault_id`. `client.beta.vaults.delete(vault_id)` issues DELETE /v1/vaults/{vault_id} and returns a `BetaManagedAgentsDeletedVault`. `client.beta.vaults.archive(vault_id)` issues POST /v1/vaults/{vault_id}/archive and returns a `BetaManagedAgentsVault`. The two therefore differ in HTTP verb, path and return type. The variable `client` below is an SDK client instance.

```python
deleted = client.beta.vaults.delete(vault_id)    # BetaManagedAgentsDeletedVault
archived = client.beta.vaults.archive(vault_id)  # BetaManagedAgentsVault
```